**Which field turns on an advisor for an agent in Claude Managed Agents?**

*I went looking in the tools list, since that's where it lives for Messages.*

It sits somewhere else. An advisor is a higher-intelligence model that the working model consults for strategic guidance, and the two products configure it differently:

* **Claude Managed Agents:** set `advisor` in the agent's `multiagent` block.
* **Messages API:** add a tool of type `advisor_20260301` to the request's `tools`.

The options differ as well. In the Messages API, the advisor tool (beta) accepts `max_uses`, which limits advisor calls, and `max_tokens`, which caps the advisor's output per call. Managed Agents has neither option for its advisor, so leave both out of your agent configuration.